**Learning a newcomer's identity in the middle of a connector flow**

While Claude's request for account access is in progress, a developer's authorization server may be facing someone it can't yet identify. In the signing in with Claude beta, the developer resolves this by asking Claude who the person is. The person lands on Claude's approval page and approves there. This nested call, which the developer originates and addresses to `auth.claude.com`, is the sign-in request, distinct from the request Claude sent to the developer.